**Design note: symlinks and boundaries in a Claude Code marketplace**

A Claude Code marketplace lists plugins as entries, and each entry's `source` says where its plugin lives. This note records how our marketplace uses symlinks, given where Claude Code accepts and refuses them.

*Entry paths.* Claude Code won't install or load a plugin whose entry path it can't resolve to a location inside the marketplace's own directory. In a marketplace fetched from a remote source, such as git or a URL, that refusal includes an entry that reaches its target through a symlink resolving outside the marketplace directory. It also covers absolute paths, paths that climb out with `..`, paths spelled like a network path, relative entries in a marketplace added from a direct URL to its `marketplace.json`, and, on macOS and Linux, a backslash anywhere after the leading `./`. We therefore write every `source` in the form `./plugins/my-plugin`, relative and with forward slashes, and any symlink it crosses must point inside the marketplace directory.

*Shared server files.* When two plugins in this marketplace need the same MCP or LSP server file, we link the file into each plugin with a symlink that follows the marketplace symlink rules. A `..` path to a sibling plugin's file is not an option, since Claude Code doesn't read a server file named that way.

*Manifests.* A plugin's manifest is `.claude-plugin/plugin.json`. If `Plugin not loaded: its manifest ... was not read` states where the manifest resolves, then `plugin.json` or the `.claude-plugin` folder is a symlink to that place. The plugin's maintainer replaces the link with a copy of its target.